**Troubleshooting: a long document no longer agrees with itself**

**Situation.** Several authors have edited a Word document, and it has picked up inconsistencies. Claude for Word, the Word add-in that is generally available on Pro, Max, Team, and Enterprise plans, accepts document QA prompts, meaning prompts that check a document for internal consistency and quality.

**Symptom: a defined term changes form, or a reference points to the wrong clause.**
Ask: "Flag inconsistent defined terms and broken cross-references."

**Symptom: clause numbers skip, for example from 6.2 to 6.4.**
Ask: "Check the numbering scheme for gaps."

**Symptom: a company is the "Supplier" on one page and the "Vendor" on another.**
Ask: "Is the same party referred to by different names anywhere in this document?"

**Symptom: typos and stray commas remain after the last round of edits.**
Ask: "Proofread for spelling, grammar, and punctuation."

**Symptom: an important term is used loosely and never defined.**
This calls for an editing prompt: "Define this term and use it consistently throughout."

**Symptom: the review exposed missing content.**
Claude can write the addition. In a list of three risks, for example, ask: "Add a fourth risk addressing customer concentration."

**Before accepting fixes.** Use tracked changes mode for prompts that alter text, so that every edit appears as a revision you can accept or reject in Word's native review pane. Anthropic's guidance is to always review tracked changes before accepting them.

**If the file is a legacy `.doc`.** Claude for Word does not support that format. Save the document as `.docx` first.